# Comparison: `limited` and `unrestricted` networking side by side

The `networking` field of a Claude Managed Agents (beta) cloud environment controls outbound access from the sandbox where the agent runs. It has two modes.

| | `limited` | `unrestricted` |
| --- | --- | --- |
| Sandbox can reach | Hosts in `allowed_hosts`, plus what the allow flags open | Full outbound access, except a general safety blocklist |
| Effect on `web_search` and `web_fetch` | Bound by `allowed_hosts` | None |
| Starting value in | The Claude Console creation form, with nothing else allowed | An API create request that omits `networking` |
| Use it | As the normal choice | When the agent must reach sites you cannot list in advance |

**The starting values disagree.** A developer who learned the Console form may expect a restricted sandbox from the API as well. Omitting the field in a request produces `unrestricted`, so set `networking` explicitly. Read up on the risks of unrestricted networking before choosing that mode on purpose.

**The web tools follow the host list.** Both tools execute on Anthropic's servers. In `limited` mode, a `web_fetch` call for a URL whose host `allowed_hosts` does not match gives the agent an error result, and `web_search` drops results from such hosts. The list serves two purposes at once: a host entered so the tools can use it is also reachable from the sandbox.

**A second control sits on the tool.** `allowed_domains` or `blocked_domains`, set on the tool's entry in the agent toolset, restricts `web_search` and `web_fetch` further. This matters under `unrestricted` networking and in self-hosted environments (sandboxes on your own infrastructure), because neither one limits these tools.